The month-end-prep skill in Anthropic's Small Business plugin gives Claude two routes for the receipts check after the ledger's attachments have been read. With the Desktop connector available, Claude scans the receipts folder for the month being closed, asking the user for the folder's path; the default is `~/Documents/Receipts`. Without the Desktop connector, Claude is to ask the user to confirm which expenses they hold receipts for. The skill states that the step must not be silently skipped.